**Alex Halliday on the AirOps vision for agents**

Alex Halliday, CEO of the AI search content platform AirOps, described his company's aim in Anthropic's customer case study: "We're building toward a world where an agent identifies an underperforming page, drafts updated content grounded in brand voice, and publishes it, with a human only needing to confirm strategy and provide edits when needed." He presented this as something AirOps was building toward, and added, "Claude is central to that vision."